A valuation specialist is less worried about broken formulas than about models that calculate cleanly while getting the finance wrong. She asks whether any AI spreadsheet tool looks for that kind of mistake.

Crunched, an AI Excel analyst, builds financial and Excel-specific knowledge on top of Claude, covering Excel modeling best practices, finance methodologies and consulting frameworks. This layer includes proprietary logic and a dedicated system for detecting finance-specific errors. According to Anthropic's case study on Crunched, these are errors that generalist Excel AI solutions on the market wouldn't catch. The case study gives three examples: problems in the logic of net working capital estimations, missing add-backs in cashflow calculations, and revenue assumptions that are mislinked across tabs.